**Async tools, context editing and compaction across providers**

Async tools are generally available on the Claude API, Claude Platform on AWS, Amazon Bedrock, Google Cloud Vertex AI and Microsoft Foundry, and they apply to custom tools only. Context editing and compaction reach the same five platforms but remain in beta on each. For Claude Fable 5.2 and Claude Mythos 5.2 on Bedrock, the docs do not list on-demand, background or keep-tail compaction, so code should not count on those modes.